**`claude_code_key_creator_not_member` and `organization_on_hold`**

`claude_code_key_creator_not_member` and `organization_on_hold` are the two specific error codes listed for Get Skill Version, an endpoint in the Claude API's beta Skills API. Each comes with HTTP status 400, and each appears in the response body as the value of `error.details.error_code`. They are not the only possible failures: like any method, this one can also return the general HTTP errors.